**`cache_read_input_tokens` on repeat requests**

`cache_read_input_tokens` in a Claude Messages API `usage` block reports tokens read from the prompt cache. When a system message was cached with `cache_control` and a later request reuses it within the cache lifetime, this field equals the token count of the entire cached system message. On that same request `cache_creation_input_tokens` is 0, because nothing new is cached, and `input_tokens` covers the user message only.